A wedding florist's planning agent kept chatting about centerpieces after failing to reach the supplier's ordering service. The developer had expected either the save step or the session itself to stop on the expired token, and built no handling for anything else.

Claude Managed Agents (beta) works differently. A vault, the collection of credentials for one end user, stores each credential as provided, with no validation until session runtime. A successful create call therefore says nothing about whether the token works. When the agent uses an invalid one, the problem surfaces as an authentication or downstream error during the session. That error is emitted, and the session carries on.

For the florist's product, the application should watch for those emitted errors and decide its own response, such as asking the user for a fresh token, since secret values on a credential can be updated.